**Can someone show me a whole cached call in Python, including usage output?**

*First week with Claude. I keep trying to squeeze the cache setting inside `messages` and I suspect that's not needed.*

For automatic caching it isn't. In the Anthropic Python SDK, `cache_control` is a top-level argument of `client.messages.create`, next to `model` and `max_tokens`:

```python
client = anthropic.Anthropic()

response = client.messages.create(
    model="claude-opus-5-6",
    max_tokens=1024,
    cache_control={"type": "ephemeral"},
    system="You are a tutor who explains chess openings.",
    messages=[{"role": "user", "content": "Explain the Sicilian Defense."}],
)
print(response.usage.model_dump_json())
```

The system applies the cache breakpoint to the last cacheable block, and the final line prints the response's usage as JSON. Minimum token thresholds for caching still apply. On Amazon Bedrock (`bedrock-runtime`), this top-level field returns a 400 error, so mark individual content blocks there.